`subscriptions/listen` is a request in the Model Context Protocol (MCP) specification version 2026-07-28. A client sends it to open a long-lived notification stream that runs from the server to the client. It differs from a one-off request in how long it lasts: the stream stays open, and the server keeps delivering notifications on it until the client cancels it. The stream can also end if the server tears it down or the underlying transport closes.